Rollup mode, enabled by `starting_date` on the Claude API's `GET /v1/organizations/analytics/connectors` (Claude Enterprise plan, `read:analytics` scope), aggregates connector usage over a date range. Addable counters are summed across days. A distinct count is never summed where summing could double-count. A field's range value takes one of four forms: recomputed exactly over the window, approximate with typical error under 2%, null, or an exact per-day sum. The last form applies to creation-event counts, whose per-day values cannot overlap. Each field's own description says which form it uses.